To see when a user's account gained or lost a two-step verification method, an organization can read Anthropic's Compliance API activity feed at `GET /v1/compliance/activities`. Each such entry names the affected user in `user_id` (a tagged ID like "user_01HX..."), the method in `method_id` (a tagged ID like "tsvm_...") and its kind in `method_type`; none of the three is optional. An addition is logged as `two_step_verification_method_added` and a removal as `two_step_verification_method_removed`. This request filters for both:

```
GET /v1/compliance/activities?activity_types[]=two_step_verification_method_added&activity_types[]=two_step_verification_method_removed
```